`HTTPXClientInstrumentor` from OpenTelemetry, Sentry's `httpx` integration, `respx` and `pytest-httpx` all operate by patching the `httpx` package itself. By default, none of them sees requests from the Anthropic Python SDK, which go out through `httpx2`, an API-compatible fork of `httpx`. To use these tools with the SDK, call `httpx2.alias_httpx()` once at startup, before anything imports `httpx`. With `respx` and `pytest-httpx` under `pytest`, `conftest.py` runs too late for that call.

```python
import httpx2

httpx2.alias_httpx()
```